Two developers at a language-practice company disagree about how Zoom should get permission to write into their bucket. Farid wants the quickest setup; Lena prefers the safer one.

Zoom Video SDK's Bring Your Own Storage (BYOS), which writes cloud recordings directly to Amazon S3, offers two authentication methods, and the Zoom plugin for Claude labels each.

AWS Access Key is the simpler method. The customer enters an Access Key ID and an Access Secret Key, Zoom encrypts these values, and the customer clicks Save.

Cross Account Access is the more secure method. It uses an IAM role, which means entering the role's ARN and creating an IAM policy and a trust relationship in AWS. The plugin's security best practices side with Lena, advising Cross Account Access over access keys when possible.